**Tracing the hand-offs in a Claude refusal fallback turn**

To log which model declined and which took over, filter the `content` array of the Messages API response. After a request with the beta `fallbacks` parameter, each model that ran and declined during the turn leaves one marker carrying `from.model` and `to.model`. These markers are the blocks whose `type` is `"fallback"`. The `jq` command below reads the response JSON and prints one line per hand-off.

```bash
jq -r '.content[] | select(.type == "fallback") | "\(.from.model) declined; \(.to.model) continued"'
```